`event_start` is the stream event in Claude Managed Agents live previews that announces an upcoming event's `type` and `id`. One stream connection emits it at most once per `event_id`. The buffered event, meaning the completed record such as `agent.message`, is the last thing the connection delivers for that `id`. The accumulate-and-reconcile pattern depends on both points: it creates an empty scratch entry on `event_start`, appends text from each `event_delta`, and discards the entry in favor of the buffered message's content once that message arrives.